**Importing and retrieving Lucid content through Claude**

For bringing content in, Claude has two import tools: `import-claude-board-from-url` for a board at a URL and `lucid_import_integration_cards` for integration cards. Integrations are listed by `lucid_list_integrations`, and the script catalog is obtained with `lucid_get_script_catalog`. Two further retrieval tools are `fetch` and `get_mcp_resource`, where MCP stands for Model Context Protocol. These six are part of the Lucid connector, listed in the Claude marketplace.